**Briefing for engineering leads: the Claude Code Migration Kit**

*What it is.* A kit for large-scale language migrations with Claude Code, in the GitHub repository anthropics/code-migration-kit-with-claude-code. It accompanies the blog post "How Anthropic runs large-scale code migrations with Claude Code".

*Scope.* Use it when the move is total: no file stays behind, and the old language is deleted at the end. The README itself steers the highest-volume case elsewhere. JavaScript→TypeScript, which it names the most common migration by volume, mostly needs none of the kit, since TypeScript is a superset of JavaScript. Adoption there can be incremental, file by file, and no parallel codebase is required.

*How engineers drive it.* The `prompts/` directory supplies eight paste-ready prompts, from 00-feasibility and 00b-judge-setup through 06-post-parity, with 01 to 06 worked in order, one gate at a time. Claude Code takes its operating manual from `CLAUDE.md`, which it reads when opened in the kit. The `skill/` directory adds a Claude Code skill that walks the six steps. Installing it is optional:

```
cp -r migration-kit/skill ~/.claude/skills/code-migration
```

After copying, replace `[kit path]` inside the installed SKILL.md.

*Where the money goes.* According to the README, most of the cost multiplier is the review topology, the structure of review around the work. The README also says that in testing the catches came from there, citing RUN-NOTES, so cost should be judged against what the spend buys.

*Ownership.* This is Apache-2.0 reference code published as a blog companion. Contributions are not accepted, but teams are welcome to fork it and adapt the dependency mappers for their ecosystem.